**Carrying a `max_tokens` value from Claude Sonnet 4.6 to Claude Sonnet 5**

`max_tokens`, the Claude API's hard limit on total output, faces two new pressures on Claude Sonnet 5. First, adaptive thinking runs by default, and its tokens count against the limit along with the response text. Second, the model has a new tokenizer that yields approximately 30 percent more tokens for the same text. That figure is approximate, as the real increase depends on content and workload shape. A limit tuned for Claude Sonnet 4.6 might therefore truncate equivalent output.